`GetWorkspace`, `GetModel`, `ListModels`, `CountTokens` and `CreateInference` make up the minimal IAM policy for synchronous inference on one Claude Platform on AWS workspace:

```json
{
  "Version": "2012-10-17",
  "Statement": [
    {
      "Effect": "Allow",
      "Action": [
        "aws-external-anthropic:CreateInference",
        "aws-external-anthropic:CountTokens",
        "aws-external-anthropic:GetModel",
        "aws-external-anthropic:ListModels",
        "aws-external-anthropic:GetWorkspace"
      ],
      "Resource": "arn:aws:aws-external-anthropic:us-west-2:123456789012:workspace/wrkspc_01AbCdEf23GhIj"
    }
  ]
}
```

The policy assumes AWS SigV4 authentication. A principal that uses an API key needs a separate `Allow` for `CallWithBearerToken` with `Resource: "*"`. One that enumerates workspaces needs a separate `Allow` for `ListWorkspaces`, which is account-scoped, also with `Resource: "*"`.